A backend engineer at a logistics startup steers phone calls from her own server, and one morning she suspects that events aren't arriving. She wants to check the setup from Claude and perhaps tear it down.

A webhook is an address on her server that receives events, and AgentPhone lets a user's own webhook drive calls. The AgentPhone connector in the Claude marketplace lists three webhook tools:

```
get_webhook
delete_webhook
list_webhook_deliveries
```

Going by their names, she would look at the webhook with `get_webhook`, review deliveries with `list_webhook_deliveries`, and remove it with `delete_webhook` if she decides to stop using it.